A junior process engineer has finished writing up a batch of undersized shafts and wants root-cause work to begin. Her quality lead has not signed off yet, and she asks whether the report can move ahead anyway.

Under the nonconformance report (NCR) contract in the claude-for-manufacturing plugin, it has to wait. Following rule 8 of the shared rules that govern every handoff contract, each NCR has a required `approval_state` of `draft`, `approved` or `rejected`. Two more fields may be null, but both are required before the NCR can proceed down the chain from `ncr-writeup` to `root-cause-capa`: `approved_by`, a string, and `approved_at`, a timestamp with zone. Her unsigned report currently reads:

```yaml
approval_state: draft
approved_by: null
approved_at: null
```

The NCR can go forward once the approver and the approval time are both recorded.